# Worked example: four removals and what the Compliance API can still return

Consider a Claude Enterprise organization whose integration reads content through the Claude Compliance API. Four events take place, and each ends API access to some content.

**Event 1: a chat reaches the end of its retention window.** Chats, files and projects are held under the organization's claude.ai retention policy unless a user deletes them sooner. After retention removes the chat, the API can't return it. An organization whose eDiscovery horizon is longer than that policy needs to export chat and file content before the window expires.

**Event 2: a remote session transcript is deleted.** Remote sessions run in the cloud. Outside Claude Tag, their transcripts have no default retention period: users control them by default, and the organization's retention policy also applies to sessions Claude starts from a chat. The deleted transcript is unavailable through the API. Where content must survive deletion, for example under a legal hold, chat, file, artifact and remote session content should be archived as it is ingested.

**Event 3: a Slack workspace is disconnected.** The Claude Tag session transcripts tied to it are deleted. Removing a channel or deleting it in Slack has the same effect. These cloud transcripts are under the organization's control, with no default period, and keeping them requires exporting them at ingestion.

**Event 4: a data loss prevention workflow calls a Compliance API `DELETE` endpoint.** This hard-delete is permanent, and no recovery window follows. The caller controls the outcome, so the workflow should retrieve the target content and archive it before sending the delete.